Gaps of more than 5 minutes between Claude API requests are common: a tutoring chat with a long history waits while the student works on a problem, a side-agent in an agentic system needs twelve minutes to finish, or a latency-sensitive tool receives its follow-up prompt late. Such gaps exceed the default 5-minute lifetime of a cached prompt prefix. These three situations are the typical cases for the 1-hour prompt cache, available at additional cost through `"ttl": "1h"` in `cache_control`.